A slow response from a Claude model has several possible contributors besides the model itself: how long the prompt is, how much output is generated, and how much thinking effort is applied. Model choice is summarized by a rating that is relative to the current lineup. Claude Fable 5.2 and Claude Opus 5.6 are both Moderate, Claude Sonnet 5.6 is a step quicker at Fast, and Claude Haiku 5.5 holds the Fastest spot. This rating is known as comparative latency.